Researching rent offsets for a broken heater, Tomás finds that the clinic's research tool has almost nothing on the point, and he needs to know what he can do next.

When coverage is thin, the memo skill of the legal-clinic plugin in Anthropic's claude-for-legal repository has Claude report the result count and the tool, in this form: "The search returned [N] results from [tool]. Coverage appears thin for [rule / issue]." Claude then offers four options. The first is to broaden the search query, and the second is to try a different research tool. The third is to search the web, with results tagged `[web search — verify]` that should be checked against a primary source before relying on them. The fourth is to leave `[RULE TO VERIFY]` and stop. Claude asks which is wanted, and the supervising attorney decides whether lower-confidence sources are acceptable.